**Question:** I'm briefing two associates to flag bad Claude summaries so we can build fine-tuning data later. I was going to tell them to look for missing clauses and nothing else. Good enough?

**Answer:** Omissions are one category, but widen the brief. When you collect inadequate summaries ahead of fine-tuning Claude (retraining it on your own dataset), three kinds of error are good examples of what to capture: critical legal details that were left out, context that was misunderstood, and legal terminology used inappropriately. A summary can mention every clause and still misread the situation or choose the wrong term. Flagged cases later get paired with corrected summaries. Fine-tuning itself is currently available only through Amazon Bedrock.